**Capitalization matters for Claude betas in Go and C#**

A developer who knows the lowercase `client.beta` and `betas` from the Claude Python SDK will find different spellings in Go and C#. To enable two experimental Claude API features in Go, the names go into a slice of `anthropic.AnthropicBeta`:

```go
Betas: []anthropic.AnthropicBeta{"feature1", "feature2"}
```

The C# form lists the same strings in square brackets:

```csharp
Betas = ["feature1", "feature2"]
```

In both languages the request is made through the capitalized namespace `client.Beta`, and the names live in `Betas`.